Does a recipe app have to name the model vendor?

The founder of a meal-planning app has built a kitchen assistant called Basil on Claude Managed Agents, which is currently in beta. Her designer asks whether the interface must say who makes the underlying model, or whether Basil can appear under its own name alone.

Either choice works. For partners integrating Claude Managed Agents, use of Claude branding is optional, so Basil may ship with no reference to Claude.

Once the product does reference Claude, Anthropic's branding guidelines govern the wording. The allowed forms are "Claude Agent", "Claude" inside a menu already labeled "Agents", and "{YourAgentName} Powered by Claude" for an existing agent name. "Claude Code", "Claude Code Agent", "Claude Cowork", and "Claude Cowork Agent" are not allowed. If the founder later wants the mention, "Basil Powered by Claude" fits the rules.